**`amount` and `list_amount` on the cost endpoint**

The cost endpoint of Anthropic's Usage and Cost Analytics API (beta) reports two cost fields that matter to a platform using linked billing (beta), where each request is paid either by the platform or by a linked customer.

- `amount` is the platform's own cost before credits. It is 0 for requests that the customer pays for.
- `list_amount` is the cost at list price, whoever pays.

Neither field reveals what the customer actually pays, which the platform never sees.